Backend developer Noor wants her Python job to start a many-agent fact-check with nobody sitting at a terminal. The Claude Agent SDK drives the Claude Code runtime, so it can launch a dynamic workflow, a JavaScript orchestration script that Claude writes to spawn subagents.

Three steps are needed. First, she allows the `Workflow` tool in `allowed_tools`:

```python
options = ClaudeAgentOptions(
    cwd=str(WORKSPACE),
    model=MODEL,
    allowed_tools=["Read", "Write", "Edit", "Glob", "Grep", "Workflow"],
    permission_mode="acceptEdits",
    max_turns=40,
)
```

Second, she asks for a workflow in the prompt, for example "Use a workflow to fact-check the draft investor update." Third, she streams the run through `query()`, which carries the launch, progress events, and completion. A background workflow yields one result per turn: the launch turn, then the final turn after it completes. Noor keeps the latest result.